**`stoppedEarly` and optional blocks in the MCP Inspector summary**

`stoppedEarly` shows up in an MCP Inspector load-test summary when the run ended before reaching its bounds, and it carries a `reason` and a `detail`. Several other blocks are conditional too, each appearing only when the mode that fills it is on: `steps` for a scenario, `stages` for a stepped run, `intervals` for `--load-interval`, `warmup` for `--load-warmup`, plus `openLoop`, `connections`, `churn`, `fanout` and `workers`. The summary of a default run contains none of these mode blocks.